**Will my CMEK script run unchanged on Claude Platform on AWS?**

*I have a Python script for customer-managed encryption keys (CMEK) that registers a key with `client.beta.organization.external_keys.create`, checks it with `external_keys.validate(key.id)`, and attaches it with `workspaces.update("wrkspc_...", external_key_id=key.id)`. My key is in AWS KMS anyway, so I assume it ports straight over.*

It needs changes, for two reasons. CMEK setup on Claude Platform on AWS uses a different client from the one in your script, and it has no validate step, so the `external_keys.validate(key.id)` line should come out.

The difference comes from the platform you run on, not from where the key is stored. The standard Admin API flow of register, validate and attach also accepts an AWS key, through `provider_config={"type": "aws", "kms_arn": "arn:aws:kms:..."}`, and that flow includes validation.